When the Claude for Office add-in fails to connect, one block of text gathers what is needed for diagnosis: which provider was used, the build SHA, a friendly message, the values the add-in actually sent (`Request:`), the values carried by the deployed manifest (`Manifest params:`), and the underlying SDK or HTTP error (`Raw error:`). That text comes from the **Copy error details** button on the connect-failed screen. Because it "carries everything," the `debug` command in the claude-for-msft-365-install plugin (anthropics/financial-services repository) has Claude begin there whenever an admin can supply it.